**Q: Our company has a parent organization with several linked Claude Enterprise organizations under it. Can one key read plugin versions in the child organizations?**

It can, provided the key has the `read:org_audit` or `read:compliance_org_data` scope and was created for all of the parent organization's linked organizations. Such a key can set the `organization_id` query parameter on List Plugin Versions to read a child of that parent instead of the organization the key was created in. Give the child's UUID or its `org_`-prefixed ID:

```
GET /v1/organizations/plugins/{plugin_id}/versions?organization_id={child_org_id}
```

The `read:compliance_org_data` scope is accepted only while the Compliance API is enabled. An organization that is not a child of the key's parent, or where the Plugins API is not available, returns a 404.